**SEP-1686 (Tasks): audit logging by receivers**

SEP-1686 is a Model Context Protocol (MCP) proposal created on 2025-10-20 and preserved as a historical record of the experimental tasks feature in the `2025-11-25` specification. A task lets a request's state and result be queried later by task ID. For the receiver, the party that handles a task-augmented request, the proposal sets two logging recommendations at SHOULD level: log task creation, completion and retrieval events for audit purposes, and include session or auth context in those logs when that context is available. The current MCP specification, not this record, holds the authoritative requirements.